**How many domains fit in a managed agent's list?**

Sixty-four is the ceiling. Claude Managed Agents (beta header `managed-agents-2026-04-01`) limits every web domain list to 64 domains, and it reads those lists from the agent toolset, where `web_search` and `web_fetch` have their entries. A developer who calls the Messages API restricts the same tools in a different spot, on the tool definition inside the request. Whichever product is in use, the permitting list is named `allowed_domains` and the forbidding list is named `blocked_domains`.